**Letting a print-shop agent use the shop's own quote calculator**

A print shop's developer has an order-preparation agent working on the shop's server and now wants it to call an in-house function that prices a job from paper stock and quantity. He searches the command-line worker's options for a way to plug the function in and finds nothing.

On Claude Managed Agents, this kind of developer-supplied capability is a custom tool. For self-hosted workers, the processes that claim sessions from the queue, custom tool support depends on which worker is running. The `ant` CLI worker doesn't support custom tools. The SDK workers for Python, TypeScript, and Go do.

The fix is to replace the CLI worker with an SDK worker in one of those three languages. Always-on polling remains available after the move. Self-hosted workers are in beta on the Claude API and Claude Platform on AWS, under the beta header `managed-agents-2026-04-01`.